**Identifiers to gather before narrowing a Claude CMEK key**

Two kinds of identifier are needed to restrict an AWS KMS key, used as an Anthropic customer-managed encryption key (CMEK), to chosen workspaces: the ID of the Anthropic organization, and one compartment ID for each workspace using the key. In the `AllowAnthropicCMEKCrypto` statement of the key policy, they go on these lines:

```json
"kms:EncryptionContext:anthropic:org_uuid": ["<ORGANIZATION_UUID>"]
"kms:EncryptionContext:anthropic:compartment_uuid": ["<COMPARTMENT_UUID>"]
```

The organization ID overwrites `<ORGANIZATION_UUID>`, and the compartment IDs overwrite `<COMPARTMENT_UUID>`. Leaving out a workspace's ID means that workspace can't use the key.